**Two renames, or a reclaimed organization name, in a Claude Tag Bundle**

Take a repository renamed from `lab/a` to `lab/b` to `lab/c` while the Bundle's stored name never changed. If another repository now uses `lab/b` and you may add it, sending `lab/b` goes through and grants that other repository. Likewise, `lab/*` goes through after the organization is renamed, provided a different connected GitHub organization picked up `lab` and you may add it. These are two easily missed cases where Update Bundle Repositories, in the beta Claude Tag API for Claude Enterprise, accepts a former name.